**Q: I turned Cowork off for our company months ago. After we updated Claude Desktop it seems to be back, merged with Chat. What happened?**

You're seeing Unified Claude, which combines Chat and Cowork into one experience. Current versions of Claude Desktop have it on by default, even where an admin switched Cowork off earlier. If you turn Unified Claude off, you lose both Chat and Cowork, while Code is unaffected.

There is one exception. Where your earlier settings leave only Code on, the newest versions keep it that way until December 17, 2026. If you're moving users from Claude Enterprise to Claude Desktop on your own cloud provider, build your screenshots and training around the Unified Claude layout.